Replay Theater, the Claude Code mod for stepping through the last turn's file edits, lists no dependencies and no third-party notices. It is shared as-is as part of claude-code-playground, the GitHub repository anthropics/claude-code-playground. It is not an official Anthropic product, and no support or maintenance is implied; the repository's root README and LICENSE give further details.